**I run two Claude Code sessions on the same repo and they edit the same files. What do worktrees let me do about that?**

Worktrees give each Claude Code session a separate git checkout, so your two sessions each edit their own copy of the files. Running parallel sessions this way has three parts. You start Claude in an isolated checkout, you control what gets copied into that checkout, and you clean up afterward.

Use worktrees for sessions you run yourself, as in your case. Subagents, the delegated workers inside a session, can each get a worktree too. Agent teams, which are experimental and disabled by default, are an exception: they don't isolate teammates in worktrees.